An online auction house writes long catalog essays with Claude on AWS. All of its calls go through a shared wrapper built on Converse, against Amazon Bedrock (bedrock-runtime). The team wants paused essays to carry on from where they stopped and asks whether the wrapper can stay as it is.

Resumable Messages is the feature that continues a paused turn, and it is available in beta on Amazon Bedrock (bedrock-runtime) through InvokeModel only. Converse isn't supported, so the essay calls have to move to InvokeModel.

The team has two other AWS routes to consider. Amazon Bedrock offers Resumable Messages in beta, and so does Claude Platform on AWS. One exclusion applies to both Bedrock options: neither Amazon Bedrock nor Amazon Bedrock (bedrock-runtime) has the feature in AWS GovCloud. The beta header is `resumption-2026-10-08`.